A Zoom access token is used by placing it in the `Authorization` header of an API call, after the word `Bearer`. The zoom-oauth skill, the authentication reference in the partner-built Zoom plugin for Claude (anthropics/knowledge-work-plugins), illustrates this with a request for the user associated with the token:

```bash
GET https://api.zoom.us/v2/users/me

Headers:
Authorization: Bearer {ACCESS_TOKEN}
```

The placeholder `{ACCESS_TOKEN}` stands for the token that the app obtained from Zoom's OAuth token endpoint.